**New here. I built on the Claude Agent SDK and a teammate uses Managed Agents. Do we have work to do for the thinking prefix check?**

Probably not. The prefix check applies to Claude models with preserved thinking, such as Claude Opus 5.5, and fails when content ahead of a returned thinking block has changed. Your teammate is covered: when Claude Managed Agents manages the conversation history, nothing needs changing, and the same goes for Claude Code and claude.ai. Your case carries one condition. With the Claude Agent SDK managing the history, you're covered provided the system prompt you hand the SDK stays the same. Developers who call no model with preserved thinking also have nothing to change.